# Code review: a version check for the Claude Desktop offline installer

A teammate proposed this command to detect new offline installers of Claude Desktop on third-party (3P) for Windows x64:

```bash
curl -sS -L -o claude-offline.msix \
  https://claude.ai/api/desktop/win32/x64/offline/latest/redirect
```

**Host.** `claude.ai` can answer a script's request with HTTP 403. Scripts should swap it for `api.anthropic.com` and keep the path unchanged.

**Redirect.** The URL redirects to the installer for the newest version whose rollout has completed, and the version number is in the redirect's `Location` header. Detection needs only a `GET` request that doesn't follow the redirect, so `-L` and the large download are unnecessary here:

```bash
curl -sS -o /dev/null -D - \
  https://api.anthropic.com/api/desktop/win32/x64/offline/latest/redirect
```

**Overwriting.** The original writes over the previous file. Just after a new version appears in `Location`, its offline installer may not be available yet. The download then fails with HTTP 404, with no fallback to an older installer. Download to a new file name, keep the last good installer, and retry later.

**Other platforms.** Every URL follows `https://claude.ai/api/desktop/<platform>/<arch>/offline/latest/redirect`. `win32/x64` and `win32/arm64` give a Windows `.msix`. `darwin/arm64` (Apple silicon) and `darwin/x64` (Intel) give a macOS `.dmg`. `linux/x64` and `linux/arm64` give a `.deb` for Ubuntu, which is in beta. If the script covers Linux, expect that some versions might have no offline installer, in which case the download works again with the next version.